**Q: Claude's response asked for my stock price tool, and I ran it. How do I hand the answer back so it lines up with that call?**

Send a `tool_result` block in a subsequent `user` message, and set its `tool_use_id` to the `id` of the `tool_use` block. In the Claude API's client tool pattern, where you run the tool yourself, the model emits something like this:

```json
{"type": "tool_use", "id": "toolu_01D7FLrfh4GYq7yT1ULFeyMV", "name": "get_stock_price", "input": {"ticker": "^GSPC"}}
```

You run `get_stock_price` with `{"ticker": "^GSPC"}` and return the output in `content`:

```json
{"type": "tool_result", "tool_use_id": "toolu_01D7FLrfh4GYq7yT1ULFeyMV", "content": "259.75 USD"}
```

The identifier `toolu_01D7FLrfh4GYq7yT1ULFeyMV` appears in both blocks, as `id` in the first and as `tool_use_id` in the second.